`3d-print-designer` is one of the components included in 3D Print Designer, a plugin in the Claude marketplace. Its description says to use it when someone needs a functional part for a 3D printer and describes that part in words. The examples it names are a bracket, box, holder, stand, hook, spacer, knob or adapter. It also applies when the person asks for an STL or 3MF file of such a part.